**Keeping the stream moving while a report export runs**

An agent asks for a slow report export, and a moment later a second call needs a person's approval. If the client ran the export inline, the approval request would sit unread until the export ended. With async tools on in Claude Managed Agents, the agent keeps working while calls are open, so a Python client gives its loop only two jobs: read an event and hand it off. The export and the approval each go to a separate `threading.Thread`, which answers the session itself with `events.send`.

```python
def send(reply) -> None:  # called from the worker threads
    client.with_options(max_retries=100).beta.sessions.events.send(session.id, events=[reply])

threading.Thread(target=run, args=(event,)).start()  # run() executes the tool, then calls send()
```